A quality assurance director has just finished a policy that lists which code changes an AI reviews and which a person must approve. He asks whether he can file it away as settled.

Fiona Fung, Director of Engineering for Claude Code and Claude Cowork, advised against treating such a split as fixed. Speaking at Code w/ Claude SF 2026 about the Claude Code team's "trust but verify" approach to code review, in which Claude handled style, bugs and tests while humans reviewed where domain expertise was important, she said it is important to continually evaluate the arrangement. Her reason was that the right balance of trust versus verify will keep changing as the models improve. In her words, "What you need humans for today might look different with the next model." Following that advice, the director would keep re-examining his policy as models change.